The warning signs in the risk assessment skill (Skill 2) of Anthropic's bio-research plugin include three that concern numbers and timing. The skill scores each project assumption from 1 (very likely) to 5 (very unlikely). It flags a project that has risk level 5 assumptions more than 2 years out, a project with more than 3 assumptions at risk level 4-5, and a project whose highest-risk assumptions sit at the end of the timeline.